A podcast-notes generator built on Claude is being tuned against an eval. Its developer gives a helper agent nothing but transcripts, and the helper proposes editing a file that must stay untouched while chasing the wrong metric.

In eval hill-climbing with Claude Code, that helper is the analyzer subagent, and it needs more than the train-split traces. It also gets the train rows of `results.jsonl`, which show every metric's per-case score, and the train rows of `trajectory/scores.tsv`, which show how each case has moved across all prior rounds. The briefing includes the current version of the artifact being iterated on, here the notes prompt, plus the agreed scope and off-limits list. Finally it names the metric this round targets. On round 1 that is the initial goal, along with the guardrail metrics that must hold.